Which Claude models can have a classifier refusal retried by the API itself? In the Sonnet family, `claude-sonnet-5-6` and `claude-sonnet-5-5` can. Opus contributes `claude-opus-5-6`, `claude-opus-5-5` and `claude-opus-5`. Mythos has `claude-mythos-5-2` and `claude-mythos-5-1`, and Fable has `claude-fable-5-2`, `claude-fable-5-1` and `claude-fable-5`. Those ten make up the supported models for server-side fallback, the beta that a Claude API request turns on with the `fallbacks` field.